**Do Anthropic's DeepResearch Bench II costs include search fees?**

I'm sketching a budget for a research agent on the Claude API and wanted to borrow the per-task figures, like $1.11 for Claude Sonnet 5.5 at `high` effort over all 50 tasks. Is that all-in, searches included?

That number is model tokens and nothing else. Anthropic priced each model's own tokens at list prices, reading them from the usage records of the attempts and averaging over three runs. Searching contributed no separate fee, because the search and fetch tools were hosted by the evaluation harness and added no charges. The agent still searched a lot: 12 to 33 times per task, with refused attempts counted. If the tools in your own agent carry a charge, add it on top of any token estimate you take from these results.